One client object often handles many unrelated chats, so a value that identifies a conversation belongs to the individual call. The Anthropic TypeScript SDK accepts such a value for OpenTelemetry tracing outside the message body. Close the body object, add a comma, and pass a second object of request options. Inside it, `openTelemetry` carries the field `conversationId`.

```typescript
await client.messages.create(
  {
    model: "claude-opus-5-6",
    max_tokens: 1024,
    messages: [{ role: "user", content: "Hello, Claude" }],
  },
  { openTelemetry: { conversationId: "conv_42" } }, // options, not body
);
```